**Get Slack Workspace (Claude API, beta)**

Get Slack Workspace is a beta endpoint of the Claude API for Claude Tag. It is called with the HTTP method `GET` on this path:

```
GET /v1/organizations/claude_tag/slack_workspaces/{id}
```

A call returns a single Slack workspace that the organization has connected, together with that workspace's settings. The `{id}` segment of the path selects which workspace comes back. The response covers one workspace per request.